An online bookstore's developer is building an internal status dashboard that shows which Claude batch jobs exist and which files are uploaded. The dashboard should display things and never start or change anything.

On Claude Models on Google Cloud (Anthropic managed), the predefined IAM role for this is `roles/claude.viewer`, shown as Claude Viewer. It carries every `get` and `list` permission on workspace resources, and those are the read-only permissions. With it the dashboard can call `GET /v1/messages/batches` and `GET /v1/files`. He grants the role on the Google Cloud project.

The role cannot send messages or count tokens. If he later adds a button that asks Claude to summarize the day's jobs, `POST /v1/messages` will return HTTP 403, because it requires `messages.create`. Token counting fails the same way without `messages.countTokens`. Both permissions are in `roles/claude.user`.